# Timeline of One Tunnelled Request Through srt-proxy

This sequence follows an HTTPS request through `srt-proxy`, the standalone HTTP proxy of Anthropic's Sandbox Runtime, in which an external process called the decider approves every forwarded request.

**Stage 1: the tunnel.** The client sends a CONNECT. The proxy permits no opaque tunnels and TLS-terminates each one, which lets the decider see every request inside it.

**Stage 2: checks before the decider is asked.** The Host header and the TLS server name must name the CONNECT target. Non-ASCII hosts and unusual request targets are refused rather than normalized. The request must also be one the decider can read, measured in UTF-8 bytes: no more than 190 header values (Host apart, with a valueless name counting as one), 64 KiB of header names and values, 8 KiB for each of `host`, `hostHeader`, `sni` and `path`, and 1 MiB for the whole `req` frame. Anything larger gets 400 with `X-Deny-Reason: bad_request`.

**Stage 3: the verdict.** The proxy sends the `req` frame and waits. Only a well-formed allow for that request's id, arriving in time, lets the request continue. Every other result refuses it.

**Stage 4: resolution.** Up to this point the proxy has made no DNS query and no upstream connection, and a denied, refused, timed-out or malformed request ends without either. After an allow, the proxy resolves the hostname once and drops loopback, link-local and metadata addresses, the host's own addresses, and the private ranges `10/8`, `172.16/12`, `192.168/16`, `100.64/10` and `fc00::/7`.

**Stage 5: the dial.** The proxy connects to the address that passed the check. When it runs with `--parent-proxy`, that address check belongs to the parent proxy instead.